**Q: We kept our cloud provider keys so staff could choose Claude Enterprise at sign-in, but Claude Desktop's welcome screen has no option for it. What did I miss?**

With the cloud provider keys kept (those starting with `inference` or `bootstrap`, for example), the welcome screen should offer **Or sign in with Claude.ai**. When it doesn't, either `disableDeploymentModeChooser` is still set or `deploymentMode` is `3p`.

Remove both keys from the policy or profile. If your settings come from a bootstrap server, also take `disableDeploymentModeChooser` out of what that server returns, since the key counts from there as well. Until users can click **Or sign in with Claude.ai**, Claude opens with your cloud provider and nothing migrates to Claude Enterprise.